**Jobs that never close on an older SDK**

Marco maintains a job queue that sends work to Claude Code through the TypeScript Agent SDK. A job closes when a result echoes its message's `uuid` in `user_message_uuid`. On one older deployment, failed jobs and jobs ending in a deferred tool call stay open.

The installed version explains the gap. On Agent SDK v0.3.265 or later, every result of a turn that answered a message sent with a `uuid` carries the field. Older releases leave holes:

| Version | Results lacking `user_message_uuid` |
| - | - |
| Before v0.3.265 | Success results of turns started by a regular message (no `isSynthetic: true`) that sent no API request or ended with a deferred tool call |
| Before v0.3.246 | Error results as well |
| Before v0.3.216 | Every result |

Upgrading that deployment to v0.3.265 or later closes all three gaps.